**Q: What does "Technology / Product Complement" cover in the S&P Global Corp Dev tear sheet?**

It is one of the three buckets of Strategic Fit Analysis in the Corporate Development (Corp Dev) tear sheet, an acquisition target profile produced by S&P Global's tear-sheet skill. The bucket addresses three questions: whether the target fills a gap in the acquirer's portfolio, what the target's tech stack looks like, and who its technology vendors are. One case gets special handling. If the target is already using the acquirer's technology, the skill tells Claude to explain why that is a strong integration signal. As with the other buckets, the write-up is 2-3 sentences of reasoning rather than a vendor list.